One million users is the mark that an AI-powered platform for professional services had recently passed, according to Anthropic's Q&A with CTO Joel Hron. Anthropic described it, on the strength of that number, as among the most widely adopted AI tools in its field. The platform is CoCounsel, and its maker is Thomson Reuters, whose software and research tools serve professionals in law, tax, accounting and compliance.